A backend developer at a publishing house is about to build many indexes in LlamaIndex and would like to declare her model choices and chunk length in one place near the top of her Python code.

The Claude Cookbook recipe "Multi-document agents" (published March 2, 2024) does this with LlamaIndex's `Settings` object, imported from `llama_index.core`. It sets three values: Claude Opus 5.5 as the LLM, a Hugging Face model for embeddings, and a chunk size of 512.

```python
from llama_index.embeddings.huggingface import HuggingFaceEmbedding
from llama_index.llms.anthropic import Anthropic
from llama_index.core import Settings

llm = Anthropic(model="claude-opus-5-5")
embed_model = HuggingFaceEmbedding(model_name="BAAI/bge-base-en-v1.5")

Settings.llm = llm
Settings.embed_model = embed_model
Settings.chunk_size = 512
```

After this step, the recipe's index-building calls, such as `VectorStoreIndex.from_documents(...)`, receive only the documents.